Porting Claude Admin API code from Python to TypeScript means respelling the two-word accessors under `client.beta.organization`. Python separates the words with underscores, while the TypeScript SDK uses camelCase. The accessor for API keys becomes `apiKeys`, the one for rate limits becomes `rateLimits`, service accounts are reached through `serviceAccounts`, and customer-managed encryption keys through `externalKeys`.

| Python SDK | TypeScript SDK |
| --- | --- |
| `api_keys` | `apiKeys` |
| `rate_limits` | `rateLimits` |
| `service_accounts` | `serviceAccounts` |
| `external_keys` | `externalKeys` |